**Which deletion guidance applies to a business using Claude**

Mei is a developer at a travel booking startup. Her colleagues chat with Claude on a Team plan, and her own code sends requests through the Anthropic API. Asked in a planning meeting how deleting data works, she finds several Anthropic Privacy Center articles and is unsure which ones describe her company.

The deciding question is whether the product is commercial or consumer. The Privacy Center guidance on deleting data sent via Team and Enterprise plans applies to Anthropic's commercial products, such as Claude for Work and the Anthropic API. Her company's use falls on that side.

For her colleagues' chats, that guidance says that deleting a chat removes it from visible history and that Anthropic also retains data in backend systems. For her API requests, it refers readers to a further Privacy Center article about deleting data sent via API.